# How to register a Managed Agents webhook endpoint

Claude Managed Agents can notify your server of session and vault state changes by POSTing to a URL that you register. Registration happens in the Console, because there is no programmatic API for managing endpoints yet.

1. **Prepare the URL.** It must use HTTPS on port 443, and its hostname must be publicly resolvable. A plain HTTP address, a service listening on another port, or a name that resolves only inside your network does not meet the requirement.

2. **Open the Console and go to Manage -> Webhooks.** Create the endpoint there with your URL.

3. **Choose event types.** Each event has a type in its `data.type` field, and you subscribe type by type. An endpoint subscribed only to `session.status_idled` will not be sent `vault_credential.refresh_failed`, so select every type that your handler acts on.

4. **Copy the signing secret immediately.** The secret is 32 bytes and starts with `whsec_`. The Console displays it once, when the endpoint is created, so store it before you leave the page.

5. **Give the secret to your server.** Set it as the environment variable `ANTHROPIC_WEBHOOK_SIGNING_KEY`. In the Python SDK, the client picks it up with no extra argument:

```python
import anthropic

client = anthropic.Anthropic()  # reads ANTHROPIC_WEBHOOK_SIGNING_KEY from env
```

The beta method `client.beta.webhooks.unwrap()`, which verifies the signature on incoming deliveries, uses the secret from that variable.

To replace the secret later, return to Manage -> Webhooks, where secret rotation is supported.